**`to_dict(orient="records")` and `insert_many` for RAG data ingestion**

`to_dict(orient="records")` and `insert_many` are the two Python calls that load data into MongoDB in the March 2024 Claude Cookbook tutorial on building a retrieval-augmented generation (RAG) system with Claude and MongoDB. The first is a pandas method that converts `combined_df`, the DataFrame of tech news articles and their embeddings, into dictionaries. The second is a PyMongo method that writes those dictionaries to the collection in a batch operation.

```python
combined_df_json = combined_df.to_dict(orient="records")
collection.insert_many(combined_df_json)
```